# Worked Example: A Format Conversion Request with the Contenta Converter Plugin

**The situation.** A photographer keeps a set of camera RAW files and several HEIC images on a Windows PC and wants copies in AVIF with a watermark on each. The photographer has added the Contenta Converter plugin from the Claude marketplace, where its listing has an "Add to Claude" button, and asks an AI agent to do the job.

**Does the machine fit?** It does. The plugin exists to let an AI agent use Contenta Converter on a Windows PC. It runs locally on that computer and acts on the user's own files, which is where these photographs are.

**Which component applies?** The plugin includes a component named contenta-image-processing. Its description says to use it when the user asks to convert image formats, and it lists camera RAW, HEIC, AVIF, JPEG XL, PSD and PDF among them. All three formats in the photographer's request are on that list.

**Is the watermark covered?** The component's description names four operations: convert, resize, watermark and tag. Conversion and watermarking are both among them. Had the photographer also asked for smaller copies or for tags on the images, those requests would match the same description.

**What does the work?** According to its description, contenta-image-processing carries out these operations with the Contenta Converter CLI, a command-line interface whose command is `contenta`.